A small team runs a podcast-hosting site with a Python worker for background jobs and a TypeScript web server. Both halves need facts about Claude models, and the two developers assumed they would have to learn two separate lookup interfaces.

They don't. The Models API on Claude Platform appears in the Claude SDKs as two calls, and the method names match in Python and TypeScript. `client.models.retrieve("<model-id>")` takes one ID and gives back the metadata for that single model. `client.models.list()` gives back all models. The worker, which only cares about Claude Opus 4.8, uses the first call, and the web server's admin page uses the second.

```python
one = client.models.retrieve("claude-opus-4-8")
print(one.display_name)   # "Claude Opus 4.8"

for m in client.models.list():
    print(m.id)
```

The TypeScript server calls `client.models.list()` under that same name.